The `ref` field of an `Attachment`, the artifact type in the hillclimb state schema (v2) for the claude-api skill's eval reports, is a string that locates the artifact. It accepts three forms: a path relative to the flow root, a `data:` URI, or a URL.

```json
{ "kind": "image", "ref": "inputs/chart.png" }
```

When `ref` is a path, file size decides the handling. A file under 2 MB is inlined as `data:` at build time, and a larger file becomes a download chip.